A support manager at a bookkeeping service notices that some customers open their Verification Portal link late and find that it no longer works. She asks a developer to show each customer a deadline next to the link instead of leaving them to guess.

The deadline is already in the Claude API's response. The Create Action URL endpoint (`POST /v1/user_profiles/{user_profile_id}/action_urls`) returns a `UserProfileActionURL` object whose `expires_at` field tells when the URL stops working. The value is a date-time string in RFC 3339 format:

```json
"expires_at": "2026-03-15T10:15:00Z"
```

The developer parses that string with an RFC 3339 parser and displays the resulting time beside the link. Reading `expires_at` from each response gives the real cutoff for that particular URL.